An engineer at a biotech company has to recommend a language model for a research assistant, and he would like to see how another scientific team made that decision rather than guess at criteria.

FutureHouse, a nonprofit that builds AI agents for scientists, is one documented example. It evaluated numerous AI models with LAB-Bench, its own benchmark evaluation, and then selected Claude. According to Anthropic's case study, three capabilities that scientific applications demand drove the choice. The first was recognizing uncertainty, meaning that the model indicates when evidence is insufficient. The second was contextual understanding of complex literature. The third was transparent reasoning, so that researchers can see how conclusions were reached. The engineer can use that sequence, a benchmark comparison followed by those three criteria, as a reference point for his recommendation.